TRY, Norway's largest communications group, reduced the time its teams spend on routine tasks by 30% with Claude Enterprise, according to Anthropic's customer case study. The reported effect of that saving was that teams were freed for higher-value work for customers, specifically creative and strategic work. Anthropic lists the figure as one of the two headline results for TRY.